**Q: My patch request to the Zoom Phone call handling API keeps failing and I can't tell which part is off. Where would you start?**

Work through the four checks in the Phone troubleshooting guide of the Zoom Plugin, a partner-built Claude plugin in anthropics/knowledge-work-plugins. Begin with `extensionId` and confirm that its target type is correct. Next, see whether the payload subsetting, the subset of the payload you send, matches the endpoint context. Phone numbers are the third item: they should be in E.164 format where that is required. Finally, verify that any enum and action values are valid for the current API version.